**Q: Coming from REST APIs where updates use PATCH. How do I create, fetch and edit an RBAC group with the Anthropic Rust SDK?**

RBAC (role-based access control) groups are managed through the beta resource `client.beta().organization().rbac_groups()`, and the update is a `POST`, not a `PATCH`.

- `create(RbacGroupCreateParams)` sends `POST /v1/organizations/rbac_groups`.
- `retrieve(RbacGroupRetrieveParams)` sends `GET /v1/organizations/rbac_groups/{rbac_group_id}`.
- `update(RbacGroupUpdateParams)` sends `POST /v1/organizations/rbac_groups/{rbac_group_id}`.

Awaiting any of the three returns a `BetaRbacGroup`. In the URL, the difference between create and update is the `{rbac_group_id}` segment.

```rust
// params: RbacGroupUpdateParams
client.beta().organization().rbac_groups().update(params).await
```